**If I delete my messages, or the whole Slack thread, is the conversation with Claude Tag gone too?**

No. Deleting messages or the thread in Slack doesn't remove them from the session's transcript. Claude Tag keeps everything Claude read and said in a thread in that transcript, which is stored on Anthropic's side.

The transcript is part of what makes a thread durable. The thread stays in Slack, and because the transcript is kept, the working session behind the thread can pick up where it left off whenever someone replies. That continuity lasts for as long as the session is kept.